`gateway` mode, which runs the `cma-egress` proxy between sandboxes and the internet for self-hosted Claude Managed Agents on Kubernetes, needs cluster preparation in three cases. On Azure Kubernetes Service (AKS), meet the AKS requirements for `gateway` mode. With node-level DNS, turn it off on sandbox nodes, because sandboxes that can reach it fail their startup checks. If your own network policies allow cluster DNS, exclude sandboxes from those policies.